Amazon Bedrock supports adaptive thinking, in which Claude determines for each request whether to think and how much, through the Messages API. The supported models are Claude Fable 5.1, Mythos 5.1, Fable 5, Mythos 5, Opus 5.5, Opus 5, Opus 4.8, Opus 4.7, Sonnet 5.5, Sonnet 5, and Haiku 5.5. Amazon Bedrock (bedrock-runtime) is listed as a separate platform with its own set of models.